**Q: I'm new to this, so correct me if I'm off. With the ap-processor skill in Anthropic's small-business plugin, not every billing problem lands on me as the owner to resolve, does it?**

That's correct. The skill tells Claude to sort exceptions, meaning problems found while checking vendor bills, into three buckets before presenting them:

- **Owner decides:** coding questions, whether to accept a price increase, and whether to short-pay.
- **Vendor must answer:** quantity shorts, missing invoices, and charges for undelivered goods.
- **Bookkeeper handles:** prior-period corrections and anything already closed.

A bill priced higher than expected is therefore the owner's call to accept or not, while a delivery that came up short goes to the vendor for an answer.